# Welcome note for a new smart reports delegate in Claude Enterprise

You have been given delegated access to smart reports, the Claude Enterprise feature that shows how an organization uses Claude. This means you can run reports on certain groups, departments or cost centers without being an admin.

**What the reports are for.** Use them to understand how your teams are adopting Claude and to plan investment in it. Don't use them to evaluate an individual's performance or to make employment decisions, because they aren't designed for that.

**What you will see.** In **Analytics**, **Smart Reports** is the only thing shown to you. Your list is called **Your reports** and contains only reports you ran. Click "New report" and open **People in scope** to find the groups, departments or cost centers assigned to you. They are all selected at first, and you can narrow the selection.

**What you can do with a report.** You can download it or share it with other members of your organization, just as an admin can.

**What is closed to you:**

- reporting on the whole organization or on anything outside your scope
- viewing a report someone else ran, unless it is shared with you
- renaming, archiving or deleting reports
- opening **Manage access** or changing who can run reports

**Privacy.** Your reports are covered by the same privacy guardrails as other smart reports. The attributed view, which displays user emails and session IDs, appears only when your organization's **Allow attribution to individual users** setting is on.